A controller reviewing a draft close package asks why some accounts received an explanation and others did not. She wants to know the rule before she approves the approach.

In Anthropic's anthropics/financial-services repository, the variance-commentary skill of the month-end-closer plugin gives Claude a two-part test. A line is flagged for commentary if either condition is true:

- Its absolute variance is at or above the firm's materiality threshold.
- It is on the "always comment" list, which holds revenue, headcount cost and cash.

Because the test says "either," one condition is enough. The variance is measured in absolute terms, so a large decrease counts the same as a large increase. A variance exactly equal to the threshold also qualifies, since the comparison is ≥. An account meeting neither condition is not flagged, which explains the gaps she noticed.